An online education company has Claude Code update course repositories on a timer, on cloud infrastructure instead of anyone's laptop. A developer pages through the whole cloud conversation list looking for those runs and finds none.

Nothing is broken. In the Compliance API for Claude Enterprise organizations, "remote session" is narrower than "ran in the cloud." The endpoints at `/v1/compliance/apps/sessions/remote` return sessions from four sources only: Cowork, Claude Tag, Claude Duet, and the new projects experience.

Claude Code cloud sessions, including Claude Code cloud scheduled tasks, are not returned by the session endpoints. There is one exception: a cloud session that belongs to a project in the new projects experience counts as a remote session, and coverage for that product is in beta. The developer should check whether the timed runs belong to such a project and otherwise mark them as outside the export.